Recent changes to Claude Platform are logged on its Release Notes page, the platform's dated history. A developer reads it to check whether a model, a feature, a parameter or a default value was recently added or changed, and the dates on the entries show when that happened. The page is published at `https://platform.claude.com/docs/en/release-notes/overview.md`, an address that returns Markdown because it ends in `.md`.